`design_systems_migration_started` is recorded by the Compliance API when a member starts a migration run that publishes Claude Design projects as claude.ai artifacts. The run covers projects of the types listed in `project_types`. A related type, `design_project_statement_accepted`, applies to HIPAA organizations: it means a member there chose to move Claude Design projects to claude.ai artifacts after being shown a statement about the move. Both are activity types of `GET /v1/compliance/activities`.